A developer asks Claude for a book-length draft in a single non-streaming call from Python, allows a very large output, and gets an exception in place of the draft. The Claude API Python SDK has estimated that the request would run past roughly 10 minutes, and because a connection that sits idle can drop, the SDK declines the request. The exception it raises is `ValueError`, and the setting behind it is a large `max_tokens` without streaming. Streaming the request, or overriding `timeout` explicitly, turns the guard off.